Planning where to build an agent application? Claude Managed Agents is offered on the Claude API and on Claude Platform on AWS, and neither offering has left beta. The feature as a whole is a beta feature too, identified by a dated beta header whose exact value is:

```
managed-agents-2026-04-01
```